**Q: Every model and prompt variant we tried through the Claude API got 0% on our new eval. I'm kind of proud, honestly. I guess we built something no model can do yet?**

Probably not. When everything scores about 0%, the explanation is more often a bug in the cases or in the grader (the code or judge that decides pass or fail) than a genuinely impossible task.

Treat the flat zero as a reason to inspect the eval before drawing conclusions about model capability. A quick spot-check is to run a case's reference solution, its known-good answer, through the grader. Each case should ship with at least one gold answer that passes. If the reference itself fails, the case or grader is broken and the 0% describes your eval.